**How a private equity firm contacts Anthropic about Claude for its portfolio**

A private equity firm that wants to empower its portfolio companies with Claude can reach Anthropic through claude.com/contact-sales/pe-partner, a contact-sales page. The invitation there comes with conditions: "If your firm is actively investing in AI-powered value creation, and you want to empower your portfolio companies with Claude, we'd love to hear from you." Firms of that kind are the intended audience of what Anthropic calls the PE Partner program.